**Q: I'm building a small coding agent and want it to work with Agent Skills. What does "adding support" involve, start to finish?**

It involves four things that together make up a skill's lifecycle in your agent or development tool: discovering which skills exist, telling the model about them, loading their content into the model's context, and keeping that content effective over time.

Before writing code, get familiar with the Agent Skills specification, because the integration work assumes you know it. The specification defines the format of the `SKILL.md` file that each skill contains, the frontmatter fields in that file, and the directory conventions for a skill. Your agent handles those files at each of the four stages.